**Q: How does skill-creator turn my finished skill folder into something I can install?**

It runs a packaging script that produces a `.skill` file. The skill-creator skill from the anthropics/claude-plugins-official repository gives Claude this command:

```bash
python -m scripts.package_skill <path/to/skill-folder>
```

Once packaging is done, Claude directs you to the path of the resulting `.skill` file so that you can install it.

The step, titled "Package and Present", has a condition. Claude first checks whether it has access to a tool named `present_files`. If that tool is available, Claude packages the skill and presents the file to you. If the tool is missing, the instructions say to skip this step.